A solutions engineer has an agreed brief for a dairy plant's data model and wonders which part of her tooling draws up the design and which part creates it. The Timebase Atlas plugin on the Claude marketplace splits the two jobs. Its architect component designs a domain ontology or shared library from a confirmed domain summary or brief. While designing, architect inspects existing domains and libraries over the Atlas MCP tools and reuses library vocabulary. The builder component then executes an approved ontology or library plan over the Atlas MCP write tools: it creates the domain or library, adds imports, and defines entity types, enumerations, properties and data types. Each has a precondition, since architect starts from a confirmed summary or brief and builder from an approved plan.